"The server says it announces changes, but I never hear anything," Wen tells a teammate. She is writing a support-desk agent whose MCP server adds new watchable event types at runtime, and her client has resorted to reloading the list every minute.

The missing step is an opt-in. In the MCP Events extension (SEP-3415, Final, created 2026-10-05), `notifications/events/list_changed` travels only on a `subscriptions/listen` stream, and only to a client that asked for it. The extension adds one optional boolean to the `notifications` filter of `subscriptions/listen`, shown here as a TypeScript type:

```typescript
export interface SubscriptionFilter {
  // Other existing fields...
  /**
   * If true, receive notifications/events/list_changed.
   */
  eventsListChanged?: boolean;
}
```

Wen opens a `subscriptions/listen` stream with `eventsListChanged` set to `true` in that filter. The server must also have declared `listChanged: true` in its settings for `io.modelcontextprotocol/events`. The core `list_changed` notifications follow the same stream-and-opt-in rule.